**Q: My instinct with Claude API context editing is to clear early and often so the context stays lean. Is a low trigger the right call?**

Do the opposite. Context editing removes old tool uses or thinking, and every pass rewrites the cached conversation, so frequent small clears work against prompt caching again and again. Set the trigger high enough that clears are rare, and let them happen in a few large batches instead of every turn.

Pair the high trigger with `clear_at_least`, which sets the minimum a clear must remove. When a clear would remove less than that amount, it is skipped, because the space gained would not be worth the cache write. Even tuned this way, the feature is for freeing window space and not for cutting spend.